**Case study: Claude Opus 5.6 on Amazon Bedrock, from internal tool to product**

An engineering group uses Claude through Amazon Bedrock, has a legacy zero data retention (Legacy ZDR) arrangement, and doesn't run a platform that offers Claude to customers. It wants Claude Opus 5.6 for an internal code-search tool.

**Stage one: before any confirmation.** Claude Opus 5.6 is a Covered Model, so it needs 30-day retention unless the organization qualifies for zero data retention, and that requirement applies wherever the model is offered. The group asks its account team whether zero data retention is allowed for the model on its cloud provider. Because the provider is Amazon Bedrock, AWS is also able to confirm eligibility. Until it is confirmed as eligible, the group runs the model with 30-day retention. On Amazon Bedrock, the retained data stays within the cloud provider's environment.

**Stage two: the Anthropic account team confirms.** The internal tool can now use the model with zero data retention, and no additional terms with Anthropic are signed. A non-promptable offering would be treated the same way.

**Stage three: a promptable offering is proposed.** The confirmation alone isn't enough here. The group checks whether terms it already signed cover Claude Opus 5.6. If they don't, it must accept the Platform Zero Data Retention terms before using the model with zero data retention for that offering. It also rereads the eligibility cases from the top, since the case for running a platform for one's own customers comes before the cloud provider case.

**Stage four: the security team asks to share the approval.** That team makes requests under the Cyber Verification Program. The group's eligibility might not extend to those requests, so the team consults that program's rules for Legacy ZDR.